**`helm history` as the test for a failed first tunnel install**

`helm history` tells you whether to uninstall a Claude Enterprise MCP tunnel whose first Helm install failed:

```bash
helm history mcp-tunnel -n mcp-tunnel
```

If the output holds nothing but a failed revision 1, remove the release:

```bash
helm uninstall mcp-tunnel -n mcp-tunnel
```

The uninstall keeps the `mcp-tunnel` Secret, which can hold a certificate authority (CA) already on the tunnel. Install the chart again afterward. With another install name, use it wherever `mcp-tunnel` appears.